**Third-party hosts for Claude Desktop's browser checks**

`hcaptcha.com`, `*.hcaptcha.com` and `challenges.cloudflare.com` are third-party hosts that Claude Desktop needs whichever Anthropic host allowlist (the wildcard one or the narrower one) a firewall uses.

- `hcaptcha.com` and `*.hcaptcha.com` serve the hCaptcha check at sign-in. With them blocked, sign-in can fail with a "couldn't verify your browser" message.
- `challenges.cloudflare.com` serves the Cloudflare checks that claude.ai can show before a page loads, the sign-in page included. With it blocked, the check doesn't finish.

Artifacts can also load fonts and JavaScript libraries from third-party hosts.